# Timeline: People and Meetings as Zoom WebSocket Events

This sequence strings together sample payloads and handler actions from the WebSockets reference in the Zoom plugin, a partner-built Claude plugin in Anthropic's knowledge-work-plugins repository.

1. **Jane Smith is added to the account.** The `user.created` example object holds `id` (`user789`), `first_name`, `last_name`, `email`, `type` and `created_at`. The plugin's sample handler responds by sending a welcome email.
2. **A meeting is scheduled.** For `meeting.created`, the sample handler notifies a calendar service.
3. **The meeting begins.** The handler for `meeting.started` sets the meeting's status to `'in_progress'`.
4. **Participants arrive.** Each `meeting.participant_joined` event leads the sample code to track attendance.
5. **The meeting ends.** On `meeting.ended`, the status becomes `'completed'` and attendance is calculated.
6. **The recording is ready.** The `recording.completed` handler downloads `payload.object.recording_files`.
7. **An attendee signs up for a webinar.** Registration triggers `webinar.registration_created`. Its object gives the webinar's `id` and `uuid`, and a `registrant` object supplies `id`, `email`, `first_name`, `last_name` and `join_url`.
8. **Jane's surname changes.** The `user.updated` example reports the current value, "Smith-Jones", in `payload.object` and the earlier `last_name`, "Smith", in `payload.old_object`.
9. **Jane is removed from the account.** The `user.deleted` example object contains just `id` and `email`.

The plugin's sample handler map covers the events in steps 1 through 6. It has no entries for the events in steps 7 through 9.